**Q: I remember audit logs and SCIM both being live in Claude Enterprise on the day it was announced. Am I remembering that correctly?**

No, neither was available yet on that day. When Anthropic announced the Claude Enterprise plan on September 10, 2024, it said that audit logs would be available "in the coming weeks" and that SCIM would also be available in the coming weeks. Audit logs were described as a way to trace system activities for security and compliance monitoring. SCIM, which stands for System for Cross-domain Identity Management, was described as a way to automate user provisioning and access controls.